**Are there content restrictions specific to running or late results, compared with an ordinary `tool_result`?**

There is one. With async tools on the Messages API, a running result (a `tool_result` with `status: "running"`) and a late result (a further `tool_result` sent afterward for the same call) follow the usual `content` rules for any `tool_result` block, except that neither may contain `tool_reference` blocks.

So a call whose output includes `tool_reference` blocks isn't answered asynchronously. Let the tool finish, then send the blocks in a single final result as the call's first result. Because nothing in a tool's definition marks it as async and you choose per call, other calls in the same conversation can still use running results.